**I'm nervous about pointing ngrok at the MCP Inspector for webhook testing. Does that put the whole UI on the internet? Should I allowlist the tunnel host?**

Don't allowlist it. A tunnel does forward the Inspector's whole UI port, but with the default settings and `--web`, a request arriving under the tunnel's hostname reaches only the webhook receiver and `/healthz`.

Adding that hostname to `MCP_INSPECTOR_ALLOWED_HOSTS` or `ALLOWED_ORIGINS` would serve the page and its API token to anyone with the URL. The token guards the `/api/*` routes of the web client's Node server, which can spawn processes on your machine. Also don't use `--dev`, the flag that runs the Vite dev server instead of the pre-built bundle, behind a tunnel.